**Fields on workflow task messages (Python Agent SDK)**

`TaskProgressMessage` arrives every few seconds while a Claude Code dynamic workflow runs. Its `usage` attribute is a dict with the keys `tool_uses`, `total_tokens` and `duration_ms`. The companion type, `TaskNotificationMessage`, carries `status` and `summary` fields instead. Since progress messages are frequent, a logger can throttle its output, for example by printing only after about eight new agent tool calls. Workflows require `claude-agent-sdk` 0.2.90 or later.

```python
if isinstance(msg, TaskProgressMessage):
    tools = msg.usage.get("tool_uses", 0)
    tokens = msg.usage.get("total_tokens", 0)
    seconds = msg.usage.get("duration_ms", 0) / 1000
```